**Which number predicts when the budget will trip?**

To estimate how close a Claude Managed Agents (beta) session with several threads is to its cap, read the session's own `list_cost`, since the budget is enforced against that total. Summing thread costs gives a slightly different answer, because the session's running-time charge is absent from them and each is rounded independently. Per-thread data still shows where spending went. It comes back when a thread is retrieved, as `list_cost` and `active_seconds` in that thread's `usage` object.